**List endpoint shows an address, transcript shows `null` for the same person**

*Same session, two Claude Compliance API calls: the local session list gives me `user.email_address`, but the `/messages` response has `null`. Which one is wrong?*

Neither. For local sessions (the ones that run on a user's machine), the messages endpoint never resolves email addresses, so `session.user.email_address` is `null` in every response. You can't read that `null` as a sign that the account was deleted or that it still exists.

Use the ID as your join key. Take `session.user.id` from the messages response and match it against the local session list endpoint, or call `GET /v1/compliance/apps/sessions/local/{session_id}` for that one session. These endpoints are available only to Claude Enterprise organizations.